"Where do the numbers in these company profiles come from?" asks a head of research who is deciding whether his analysts should use them. For the tear-sheet skill in S&P Global's partner-built plugin, found in the anthropics/financial-services repository, the answer is Step 3 of its workflow. Data is pulled from S&P Capital IQ through the S&P Global MCP tools, which are also known as the Kensho LLM-ready API. MCP is the open standard on which the plugin's skills are built.

According to the skill, Claude will have structured tools for financial data, company information, market data, consensus estimates, earnings transcripts, M&A transactions and business relationships. The query plan for each audience says what to retrieve for each section, and Claude maps those needs to the S&P Global tools available in the conversation. The skill requires an S&P Global LLM-ready API subscription.